Propagation delay affects per-user extension attributes in the Claude Office add-in. The Microsoft Graph write succeeds immediately, but the add-in reads the values from the user's ID token at NAA sign-in, and Azure's STS caches token claims. A new value can therefore take up to an hour to appear for a given user. An add-in that behaves as if unconfigured right after the PATCH is showing the cache, not a failure. Quitting the Office app fully, as opposed to just closing the taskpane, forces a fresh NAA token on the next launch.